A bioinformatician has read the short overview of a research-planning framework and now wants the full instructions for the step on assessing risk. He needs to know which file to open.

The scientific-problem-selection skill, in the Bio-Research plugin of Anthropic's knowledge-work-plugins GitHub repository, keeps its detailed documentation in a `references/` folder. There is one file for each of its nine component skills, numbered in skill order:

```
01-intuition-pumps.md
02-risk-assessment.md
03-optimization-function.md
04-parameter-strategy.md
05-decision-tree.md
06-adversity-planning.md
07-problem-inversion.md
08-integration-synthesis.md
09-meta-framework.md
```

Risk identification is covered in `references/02-risk-assessment.md`. The skill also lists search patterns for each file, and for this one they are `Risk.*1-5`, `go/no-go` and `assumption`. If he later wants the complete workflow, it is in `09-meta-framework.md`.